**How do I stop Claude Code from running anything in the background?**

Set the environment variable `CLAUDE_CODE_DISABLE_BACKGROUND_TASKS` to `1`. That turns off background commands, the Bash commands that Claude Code runs asynchronously while you keep prompting.

Be aware that the switch is broader than that one feature. You also lose the `Ctrl+B` shortcut that normally moves a running Bash command to the background, along with other background features such as running skills in the background. A command that reaches its timeout will stop there, since it can no longer be moved to the background. Starting Claude Code in bare mode has the same effect as setting the variable.